`recruiting-pipeline`, a skill in the HR plugin of Anthropic's anthropics/knowledge-work-plugins repository, models hiring as six ordered stages. A candidate begins at Sourced, moves to Screen, then Interview, then Debrief, then Offer, and finishes at Accepted. The skill lays these out in a table that gives each stage a short description and its key actions, and the sequence matches the skill's stated span from sourcing through offer acceptance.